**Who has to review tunnel certificates by hand?**

Only a team that signs certificates in its own PKI (public key infrastructure) must compare them against the rules for extensions, key strength, names and validity. Everyone else running MCP tunnels on Claude Platform, a research preview feature, can leave that review out. The reason is that compliant certificates come automatically from the tool that generates them for a tunnel, the setup component.